# Worked Example: From One Skill to a Larger Claude Code Plugin

Dana wants to learn the Claude Code plugin layout with as little material as possible. A plugin may hold skills, agents, hooks, and MCP servers in any combination, and none of them is required, so she begins with a single skill in a plugin named `my-first-plugin`.

Every skill gets its own directory beneath `skills/`, and that directory contains a `SKILL.md` file. Dana creates `my-first-plugin/skills/hello/SKILL.md`, with frontmatter between the `---` lines and the instructions after them:

```markdown
---
name: hello
description: Greet the user with a friendly message
disable-model-invocation: true
---

Greet the user warmly and ask how you can help them today.
```

In a session that has the plugin loaded, she types the plugin name and the skill name joined by a colon:

```text
/my-first-plugin:hello
```

Next she considers who should start the skill. The setting `disable-model-invocation: true` stops Claude from running it on its own, which suits a greeting that she wants to trigger herself. For a skill that Claude should run on its own, she would take that line out.

Her second project is bigger, with a few skills, a hook, and an MCP server. For this she installs `plugin-dev`, Anthropic's plugin in the `claude-plugins-official` marketplace. Its skills and agents help with writing such components and with validating the completed plugin. After installation she runs its command and appends a description:

```text
/plugin-dev:create-plugin a plugin with skills for writing release notes
```

Claude then walks her through designing the plugin, creating it, and validating it.